An oncologist has written a thorough description of her compound, its mechanism and the patients it is meant for. She has little time and hopes she will not face a round of follow-up questions about things she already explained.

Step 2.6 of the Clinical Trial Initialization Skill, in the clinical-trial-protocol skill of Anthropic's anthropics/healthcare repository, makes extra questions conditional. These discovery questions, meaning clarifying questions asked after the basic intake, are allowed only when the initial information is unclear, ambiguous or missing critical details needed for protocol development. The instruction is marked IMPORTANT and reads: "Do NOT ask these questions if the user has already provided clear, complete information."

Since her description is clear and complete, the skill directs Claude to skip this step and move on to creating the intervention identifier and the metadata file. A colleague who supplied a single vague line could be asked for more.